# How to connect to the Admin API from Python

These steps produce an Anthropic Python SDK client that can manage a Claude Console organization through the Admin API. They follow the Claude Cookbook's Admin API notebook, published August 26, 2026, which requires Python 3.11+.

**1. Install the SDK.** The `client.beta.organization` namespace first shipped in version 1.1.0, so earlier releases don't have it.

```
pip install -U "anthropic>=1.1.0" python-dotenv
```

**2. Log in as an organization admin.** Run `ant auth login --profile admin --scope org:admin` with the `ant` CLI. The command opens a browser, asks which organization you want, and stores a refreshable OAuth token under `~/.config/anthropic/`. As an alternative, put an Admin API key in a `.env` file as `ANTHROPIC_ADMIN_API_KEY=sk-ant-admin01-...`.

**3. Build the client and confirm the organization.**

```python
import os
import anthropic
from dotenv import load_dotenv

load_dotenv()
ADMIN_KEY = os.getenv("ANTHROPIC_ADMIN_API_KEY")
PROFILE = os.getenv("ANTHROPIC_PROFILE", "admin")

if ADMIN_KEY:
    client = anthropic.Anthropic(api_key=ADMIN_KEY)
else:
    client = anthropic.Anthropic(profile=PROFILE)

org = client.beta.organization.retrieve()
print(f"Connected to {org.name} ({org.id})")
```

The key is used when it exists, and the OAuth profile is the fallback. `PROFILE` has to match the name passed to `--profile` in step 2. It defaults to `admin` here, and setting `ANTHROPIC_PROFILE` selects another name.

**4. Read the printed name before continuing.** `retrieve()` sends `GET /v1/organizations/me` and returns the organization's name and id. An admin credential is bound to one organization, and each call after this point reads or writes that organization. If the name is unexpected, stop and fix the credential first.